**Finding the ID of a mounted repo before updating it (Managed Agents, Ruby)**

Updating a GitHub repository that is mounted in a Claude Managed Agents session requires the ID of that resource, and a session ID alone does not name it. Ruby code obtains the resource ID by asking the session for its resources and reading `id` from the repository's entry, for example the first one. The method that produces this listing is `client.beta.sessions.resources.list`.

```ruby
listed = client.beta.sessions.resources.list(session.id)
repo_resource_id = listed.data.first.id

client.beta.sessions.resources.update(
  repo_resource_id,
  session_id: session.id,
  authorization_token: "ghp_your_new_github_token"
)
```